A Claude Managed Agents (beta) session can be running and accepting input while one of its Model Context Protocol (MCP) servers is unreachable or has refused the credential. A successful start therefore says nothing about whether the server responds or the credential works. This follows from the scope of session creation, which compares each declared server's host with the environment's networking rules but leaves MCP connectivity and credentials unvalidated.